**A review timeline for an AI pilot: week, month, quarter**

In its first step, "Lay the foundation," Anthropic's Enterprise AI Transformation Guide suggests that organizations consider a pilot review cadence, meaning a fixed schedule of meetings and reports on how the pilot is going. The cadence has three layers: regular stakeholder reviews with weekly dashboards, monthly business reviews, and quarterly executive briefings.

**Each week: dashboards for stakeholder reviews.** The stakeholder reviews exist to turn raw metrics into insights that people can act on. The guide gives the weekly dashboard three jobs. It shows adoption trends, with week-over-week growth in customer service adoption as the guide's example. It points out which segments of users are having trouble. It raises a flag on any quality issue.

**Each month: the business review.** Here the question shifts to direction. The monthly review should present trend analysis that shows whether the pilot's trajectory will meet its success thresholds. Early warning indicators belong in this meeting, and the guide names two examples: user engagement that declines after the initial month, and efficiency gains that plateau.

**Each quarter: the executive briefing.** At this level, findings are synthesized into strategic recommendations. Numbers are only part of the content. The guide advises including qualitative feedback, such as user testimonials and specific use cases, alongside the quantitative metrics.

| Interval | Format | Main output |
|---|---|---|
| Weekly | Dashboards for stakeholder reviews | Adoption trends, struggling segments, quality flags |
| Monthly | Business review | Trend analysis and early warnings |
| Quarterly | Executive briefing | Strategic recommendations |